**Q: MCP tunnel setup for Claude Enterprise seems to have failed on Docker Compose with my setup token. I normally wipe state and retry. Delete `data/`?**

Keep `data/`. First confirm the result: a successful run of the setup component, which creates the tunnel proxy's certificates, ends its log with `init completed successfully`. If yours failed, correct the setup error and run the same command again from the deployment directory:

```bash
(
  printf 'Setup token: '; read -rs API_TOKEN; echo
  export API_TOKEN
  docker compose run --rm -T -e API_TOKEN setup </dev/null
)
```

Setup writes its certificate authority (CA) and the server certificate to `data/`, and it keeps a CA that it finds there. The setup token option uses the tunnel certificate API, which is in beta.